**Which upload paths does Skill content scanning cover?**

It covers two and leaves out two. Skill content scanning is an option that Claude Enterprise organizations can turn on for custom Agent Skills, and its reach depends on where a Skill was uploaded:

| Uploaded through | Scanned when the option is on |
|---|---|
| claude.ai | Yes |
| Claude Cowork | Yes |
| Skills API (`/v1/skills` endpoints) | No |
| Claude Console | No |

A custom Skill added through the Skills API or the Claude Console goes unscanned even in an Enterprise organization that has scanning enabled. For those Skills, rely on trusted sources (Skills you created or obtained from Anthropic) and thoroughly audit every bundled file of anything else before use.